# Questions and answers: changed behavior in Claude Code 2.1.333 and 2.1.334

**Why does my new cloud session have a branch named with random words?**
Version 2.1.334 changed how Claude Code on the web starts new cloud sessions on a repository. A session no longer waits for a descriptive branch name, and when none is ready the branch gets a random-word name.

**Why did the Claude in Slack app send a notice and no answer?**
According to the Claude Tag entries in the 2.1.334 changelog, the earlier Claude in Slack app's remaining answers were removed in workspaces not connected to Claude Tag. That covers Pro and Max accounts too. Most people now get a notice instead.

**How can I tell that a Gateway 429 is about a spend limit?**
Look at `error.details.error_code` in the response. Since 2.1.333, the Gateway sets it to `spend_limit_reached` on the 429 for a user who has reached their spend limit.

**Can I keep a slow PowerShell parser from overlapping with its retry?**
Yes, with an environment variable that arrived in 2.1.333:

```
CLAUDE_CODE_DISABLE_POWERSHELL_PARSER_OVERLAP=1
```

With this setting, Claude Code stops the slow parser before the retry starts, so the two don't run together.

**Does one agent in a workflow have to run until the others finish?**
No. Version 2.1.333 gave Claude the ability to stop a single running agent of a workflow, and the other agents continue.